**Q: I'm writing my first Claude Code hook, and I'd love it to log which effort level the session is using. Can a hook see that at all?**

It can, in two ways. Starting with Claude Code 2.1.133, released May 7, 2026, hooks received the active effort level through the `effort.level` field of their JSON input and through the `$CLAUDE_EFFORT` environment variable. For a shell script, the variable is the simpler route:

```bash
echo "effort: $CLAUDE_EFFORT" >> effort.log
```

The same release let commands that Claude runs with the Bash tool read `$CLAUDE_EFFORT` too, so a script launched that way can check the effort level without being a hook.